**Q: `clips:read:master`: what does it grant?**

It is a Zoom Clips classic OAuth scope for viewing clips information in sub accounts. The classic scopes reference bundled with the partner-built Zoom plugin for Claude (anthropics/knowledge-work-plugins, `skills/oauth/references/classic-scopes.md`), which is based on Zoom's developer docs, words it as "view your subAccount clips info". A single API is associated with it, List all clips. No API for creating, changing or deleting a clip appears under `clips:read:master`, so an app that requests this scope is asking for permission to list clips.